Marcus is a consultant who runs the same TypeScript admin script for several customers on Claude Platform. Before the script changes anything, he wants it to fetch the record of the company account it is working with. He has been hunting for an ID to pass in and can't find one.

None is required. The Anthropic TypeScript SDK has the beta method `client.beta.organization.retrieve()`, which takes no arguments at all: no ID and no parameters object. It calls GET /v1/organizations/me, where the fixed word `me` stands in the path instead of an ID placeholder, and it returns a `BetaOrganization`, the SDK's type for the organization. Marcus places the call at the top of the script and logs the result.

```ts
// client: the SDK client
const organization = await client.beta.organization.retrieve();
console.log(organization);
```